The "Required reviewers" rule of a GitHub ruleset is mentioned in the CI README of the pull request review crew (`pr-review-crew` in anthropics/claude-quickstarts) as an extra safeguard. According to that README, if the repository belongs to an organization, the rule can ask a team for approvals on paths you choose, which covers your critical areas without relying on the crew.